The entry `{"model": "claude-opus-4-8"}` is how Python code declares one backup model for refused Claude requests. Such dicts go in a list, the list goes to a middleware class, and the middleware goes to the client constructor. Whatever model a request specifies is still tried first.

```python
from anthropic import Anthropic, BetaRefusalFallbackMiddleware

client = Anthropic(
    middleware=[
        BetaRefusalFallbackMiddleware([{"model": "claude-opus-4-8"}]),
    ],
)
```

The class is `BetaRefusalFallbackMiddleware`, the Python SDK's form of the beta feature client-side fallback, and it handles calls to the beta Messages methods.